**Q: Zoom Video SDK Web, command channel: how do I message everyone versus just one person?**

One method does both, and the second argument decides. Start with `cmdClient`, the object that `client.getCommandClient()` returns after you join the session. Calling `cmdClient.send(message)` broadcasts the command to all participants in the session. Adding a user ID, as in `cmdClient.send(message, userId)`, targets one specific participant.

```javascript
const cmdClient = client.getCommandClient();
cmdClient.send(message);          // broadcast to all
cmdClient.send(message, userId);  // targeted
```

In either form the command stays within the current session, because the Zoom Video SDK command channel is session-scoped.